Chloe Tambe, Director of AI Transformation at HubSpot, described in a Claude customer Q&A how the HubSpot Marketing team came to Claude Cowork. According to Tambe, the team was no stranger to Claude: it already made extensive use of individual chats, shared projects, artifacts and integrations in its daily work. When Cowork arrived, Tambe said, the team did not ask whether to try it. Its question was "how fast can we go further?"